A marketing analyst pulls a list of campaign to-dos and gets back only an ID, a title and a type for each one. He needs owners and deadlines for his report and suspects the data is missing.

Nothing is missing. According to the asana-api skill's reference in Anthropic's anthropics/claude-tag-plugins repository, Asana REST API objects are keyed by a string identifier called `gid`, and compact records carry only `gid`, `name` and `resource_type`. Further fields appear when the request expands the record with the `opt_fields` parameter, which takes a comma-separated list of field names.

```
GET /tasks?project=PROJECT_GID&opt_fields=name,assignee,due_on
```

Because `gid` is a string, his script should store and compare it as text rather than as a number.